**Q: I installed a Claude Code plugin that came with a theme, and I'd love to tweak a color or two. Will editing it in `/theme` mess up the plugin's file?**

It won't. Themes that come from a plugin are read-only, so your edit never lands in the plugin's `themes/<slug>.json` file. When you edit a plugin theme in `/theme`, Claude Code saves the result as a copy in your own themes directory, where custom themes live (`~/.claude/themes/`). The plugin's original theme is left as its author shipped it, and your modified version is a personal file. Plugin themes and your own themes both appear in the same `/theme` picker.